**Fallback credit outcomes with no fix**

Certain outcomes of a fallback credit retry (a Claude Platform beta for refused requests) leave the developer nothing to repair. A retry may be served without any credit in `strict` mode as well as `best_effort` mode, with no change to make, and the reason shown is then `not_enabled` or `reprice_unavailable`. Redemption becomes impossible once 5 minutes have gone by since the refusal, or when a single-use token can't be used. The reason for that outcome is `expired`.